**`iosSimulatorEnabled` and the limits that do not apply**

`iosSimulatorEnabled` shows the iOS Simulator in Code in Claude Desktop on 3P (third-party), on macOS 15 or later with Xcode. Three other managed keys do not limit Claude's simulator tools: `allowedEgressHosts`, `allowedWorkspaceFolders` and `blockReadsOutsideWorkingDirectories`. Builds run the project's scripts. The simulator uses the Mac's network, and it can open files in the home folder.